Some proxies and gateways hold back a response until generation finishes, so Claude Code gives the retry of an unanswered streaming request a long wait for response headers: just under 10 minutes by default. That figure is `API_TIMEOUT_MS` minus one second. Setting the variable to `0` changes the wait to whichever is longer, 10 minutes plus a second per 32KB or the first attempt's wait. None of this applies on Amazon Bedrock, where both attempts share one deadline and `API Error: No response from API` reports a single duration instead of two.